Kofi writes automation scripts for a small consultancy. His script already knows the ID of a file that came out of a Zoom data request, and now it needs an address from which to fetch that file.

The Zoom Accounts API has an endpoint for this under its Data Requests tag. The Accounts reference of the Zoom plugin for Claude, kept in Anthropic's `knowledge-work-plugins` repository, summarizes it as "Get download link for data access request file":

```
GET https://api.zoom.us/v2/data_requests/files/{fileId}/url
```

Its operation ID, the name used in Zoom's API Hub OpenAPI document, is `DownloadfilesfromDataRequest`. The path is keyed by `{fileId}` rather than by a request ID, so Kofi puts the file's ID there. Because Zoom defines scope names per operation, he looks up this operation's page on the API Hub for the exact scopes before running the script.